**Create Workspace Member (Claude API, beta)**

Create Workspace Member is the endpoint in the Claude API's beta organization reference that creates a member in a workspace. Its method is POST:

```
POST /v1/organizations/workspaces/{workspace_id}/members
```

This path is identical to the one used by List Workspace Members, and the HTTP method tells the two apart: List uses GET and Create uses POST. The `{workspace_id}` placeholder holds the workspace's ID.